**A repository with an instructions file under another name**

An open-source maintainer keeps her project's guidance for coding agents in a file named AGENTS.md. A contributor wants to use Claude Code, Anthropic's agentic coding tool for the terminal, and asks whether he has to copy that guidance into a second file first.

He does not, as long as his version is 2.1.277 or later. Claude Code 2.1.277 added AGENTS.md support: in a project with no CLAUDE.md, Claude Code reads AGENTS.md instead. The condition matters here. The fallback is described for projects that lack a CLAUDE.md, and this repository has none, so the maintainer's existing file is the one that gets read.

If the contributor wants different behavior, he opens the settings with `/config` and changes it under "Project instructions".